A session record from Claude's Compliance API describes one Claude Cowork or Claude Code session and carries two kinds of data: session content and session metadata. Session content has three parts. It includes prompts and responses, the content of tool calls (web and MCP), and skills and artifacts content, which is captured as transcript text.